The per-case memo template in `/semester-handoff`, a skill in Anthropic's legal-clinic plugin, opens with the case ID, practice area, outgoing student, incoming student, supervising attorney and client. Nine headings follow: Where we are, Pending deadlines, What's been done, What's open, Client relationship, Documents drafted / filed, Communications history summary, Professor's flags for incoming student, and First-week priorities for incoming student. The memo closes with who prepared it, the date and, if applicable under the clinic's supervision model, the reviewing attorney.